Applying a drawing's general tolerance note to a feature that has no callout counts as reading, while guessing a tolerance from the picture is inference. The first is allowed at RFQ (request for quote) intake, provided the form records `reading_basis: general_note` and cites the note. The second is forbidden: if the drawing is an image without text dimensions, only what is visible gets extracted, and the line is marked so that a person reviews it. This distinction comes from `customer-inquiry-intake`, a skill in the Claude for Manufacturing plugin that instructs Claude how to process incoming RFQs.